**The JSON meta-schema in SEP-1330**

SEP-1330, a Model Context Protocol (MCP) proposal created 2025-08-11, includes a JSON meta-schema, meaning a schema that defines the allowed shape of enum schemas. It was put forward to replace the `EnumSchema` that the MCP specification's `schema.json` contained at the time. The meta-schema declares JSON Schema draft-07:

```json
"$schema": "https://json-schema.org/draft-07/schema"
```

Because the SEP is kept as a historical record of the design as accepted, implementers should treat the current MCP specification as authoritative.